"Report generation started, results to follow" reads like a promise of more output, yet the Claude Messages API treats a first `tool_result` with that text and no `status` as final. The call never became async, so a later result for it can return the 400 error ``unexpected `tool_use_id` found in `tool_result` blocks``. An application that plans to send more than one result for a custom tool call has to answer it first with a running result, which is a `tool_result` that sets `status: "running"`.